# Prompt review: four drafts for Claude Tag in Slack

A teammate drafted these messages for Claude Tag, which answers to `@Claude` in Slack. Each review comment proposes a rewrite.

**Draft 1:** `@Claude what's been going on here?`

Nothing bounds this request. Add a time limit, and choose a period you witnessed so that you can grade the answer:

```text
@Claude catch me up on this channel since Monday.
```

Asking for exactly three tasks Claude could take off your plate works similarly, since a short list is quick to judge and reusable as a menu.

**Draft 2:** a retyped bug report ending in `@Claude please look`

Forward the original message to a channel Claude is in; Claude reads forwarded messages, so retyping is unnecessary. The attached note should name the deliverable and the fallback:

```text
@Claude investigate this. If it's something we can fix, open a draft PR; if not, post who owns it and why it's theirs.
```

With both branches stated, the result is useful whether or not a fix is possible.

**Draft 3:** a thread link with `@Claude fix this`

Ask for the plan up front, so that you can redirect Claude before it starts:

```text
@Claude read the thread linked below and take over the fix it describes. Post your plan here before changing anything.
```

**Draft 4:** `@Claude send us weekly updates`

A routine, which is a scheduled job Claude runs in the channel, needs a schedule and defined contents:

```text
@Claude every Friday at 3pm, post a summary of this week's requests: how many, top themes, and anything still unrouted.
```

Each week's post then has the same shape and can be compared with the last.